Before spending his budget, the marketing manager of a furniture retailer has to settle where his ads should run, on which devices, in which sizes, and for which audiences. He buys advertising through PubMatic and wants to work through these choices in a conversation with Claude.

The PubMatic MCP connector for Claude has a capability called catalog and targeting for this part of the job. It covers geo-locations, devices, ad sizes, creatives, audiences, products, and deal lists. The capability is for Buyer or Activate Advertiser accounts, so the account he connects matters: the connector shows only the tools that the authenticated account is entitled to. Once his PubMatic account is connected, he raises each of these subjects in natural language.